**The advisor in a Claude Managed Agents roster**

An advisor is a model that the primary thread of a Claude Managed Agents session consults mid-turn for strategic guidance, such as planning, getting unstuck or reviewing before finishing. A roster can have at most one `{type:"advisor", model}` entry, and it can be the only entry. The advisor must be at least as capable as the agent's own model, or the request returns a 400. The coordinator can't message it and roster agents can't consult it. Each consultation is a short-lived `anthropic.advisor` thread billed at the advisor model's rates, and a failed consultation never fails the turn.